**Longer or reworded answers can still pass**

An answer that elaborates beyond its reference, or states the same ideas in another structure, can still be marked correct in Anthropic's Claude Cookbook guide on retrieval augmented generation (RAG), published July 2, 2024. What matters is that the key points of the Correct Answer are present, nothing critical is missing and nothing conflicts. One recorded explanation noted that added detail "merely elaborates" on the reference. This substance-based grading came from Claude 3.5 Sonnet, the judge model in the recorded end-to-end evaluation.